Every month the head of marketing at a retailer emails IT for a rundown of how her team uses Claude. IT is tired of being the go-between, but making her an admin would give her far more than she needs.

Smart reports on Claude Enterprise can be delegated. These reports analyze a team's work with Claude, its cost and its points of friction. Access can be given to specific team leads or department heads so that they run reports without becoming admins. A delegate creates and views reports limited to the groups, departments or cost centers assigned to them.

The person granting the access must be a Primary Owner, an Owner, or hold a custom role with both Analytics and Identity & Access permissions. Smart reports are off by default, so an Owner or Primary Owner has to enable them first.